The Long-Horizon Coding Agent Demo (archived at anthropics/riv2025-long-horizon-coding-agent-demo) picks its work from GitHub issues. A user creates an issue containing a feature request, and users vote on it with reactions to prioritize what gets built. An authorized user approves the issue by adding a reaction. The issue poller, which runs every 5 minutes, then detects approved issues, sorted by votes.